**We're trying to track down some clinicians but don't have their NPI numbers, and for a few we only have part of a name. Can Claude's NPI Registry connector still find them?**

Yes, that is what the `npi_search` tool is for. It finds US healthcare providers without needing their National Provider Identifier (NPI), using flexible queries that combine first and last name, organization name, location (city, state or ZIP) and specialty/taxonomy descriptions. It also supports wildcards and name alias expansion, and wildcards are useful when you have only part of a name. An example prompt that combines several criteria is "Find the NPI record for principal investigator John Smith, MD, an oncologist in Texas, and show me the specialty, license number, and license state it lists."